**Double backslashes and a quarter less memory**

About a quarter: that is the per-session improvement in memory use that Anthropic's changelog reports for one Windows update of its terminal coding tool. The same update is a reason to review skills and instructions, looking for commands where two backslashes stand together, because Bash commands began treating backslashes the way Git Bash does. The update is Claude Code 2.1.340.